Marta works as an associate at a small investment firm, and her partner has asked her to look for privately held companies that might be worth buying. She already does much of her reading and drafting in Claude, and she would like to do the company search there as well.

The Claude marketplace lists a connector made for this kind of work. It is called Grasp, and its purpose is to find, screen and analyse private-market opportunities from within Claude. Those three verbs match Marta's assignment: finding candidate companies, narrowing the list, and studying the ones that remain. A connector adds a set of tools to Claude, and the Grasp set includes `grasp_create_table`, `grasp_query_table` and `grasp_get_company`. To start, Marta opens the Grasp page in the Claude marketplace and selects "Add to Claude".